**We keep a gateway token in `ANTHROPIC_CUSTOM_HEADERS`. Will `ant --debug` hide it like it hides my API key?**

It will not. `--debug` makes the Anthropic CLI (`ant`) print HTTP requests and responses to stderr, and it redacts only a fixed list of request headers: `Authorization`, `X-Api-Key`, `Cookie` and a few others. A request header outside that list, including a token supplied through `ANTHROPIC_CUSTOM_HEADERS`, prints in full.

Request and response bodies are also unredacted, so prompts, uploaded files and vault secrets can appear, along with all response headers. If you save the trace, read it and remove anything sensitive before sharing it:

```sh
ant models list --format json --debug 2> trace.log
```